**Q: If the person ends up working from a different state than we told it, I'm guessing our claude-for-legal worker-classification analysis might no longer hold. Correct?**

Correct. The skill in Anthropic's employment-legal plugin carries a jurisdiction assumption: the analysis applies the tests operative in the jurisdictions identified at intake. It notes that classification rules vary materially by state and country, and that the test governing one purpose, such as federal payroll tax, often differs from the test governing another, such as state wage/hour. If the work will be performed in a jurisdiction that was not analyzed, the analysis may not apply as written. The same warning covers adding a new purpose later.